The `performance-review` skill in Anthropic's human-resources plugin advises reviewers to be specific. By its account, "Great job" isn't feedback, while its example sentence "You reduced deploy time 40% by implementing the new CI pipeline" is. The skill also recommends balancing positive and constructive feedback, on the grounds that both are essential and that neither should be a surprise.